A developer at a publishing house inherited an old private connection that lets Claude search the manuscript database. She wants to tear it down, and the instructions tell her to have the tokens under **Connect tokens** revoked. Her organization's Owner opens the page in claude.ai and finds no section with that name.

The missing section identifies the connection as a research preview MCP tunnel. The page for such a tunnel in claude.ai shows one of these signs:

- a **Beta** badge
- **Beta token**
- no **Connect tokens** section

Anyone who already has a research preview tunnel in claude.ai should first read the "Upgrading from research preview" guidance, before starting the Claude Enterprise tunnel removal steps. She pauses the teardown and reads that guidance before running any command.